# Five questions about waiting in Claude's async tools

Async tools let an application on the Claude Messages API answer a slow custom tool call at once with a running result (`status: "running"`) and deliver the outcome later. They work on Claude Opus 4.8 and newer models and need no beta header of their own. The answers below describe those models.

**Why is there a wait tool at all?**
Sometimes Claude has finished everything it can do and has nothing to say until a running call's result comes in. The wait tool (type `wait_20261101`) covers that gap. Lacking it, Claude would be left with two options: poll the work over and over, or end its turn empty-handed.

**Must Claude call `wait` whenever a call is running?**
No. If Claude has a report to give or an answer for the user, it can write that and end its turn. The work continues, and the application sends the result in a new `user` message when it's ready.

**Can a wait call arrive when nothing is running?**
Yes. Once the wait tool is listed in `tools`, any response may call `wait`, and the application has to answer each such call.

**How long can one wait last?**
The optional `max_wait_seconds` property on the tool entry sets the ceiling for a single wait. It takes an integer from `1` to `86400`, in seconds.

**Does the API end the wait at that limit?**
It doesn't. The API passes the number on to Claude and enforces nothing. No connection stays open during a wait and the API measures no timeout, so the application that holds the wait call applies the limit itself.